**`platform_oauth_connection_revoked` (Claude API compliance activity)**

`platform_oauth_connection_revoked` is an activity type returned by the Claude API endpoint `GET /v1/compliance/activities`. It records that an OAuth connection, meaning the consent given to an OAuth app, was revoked, which stops the app from getting new tokens through that connection. The record carries `oauth_client_id`, `oauth_connection_id` (the tagged ID of the revoked connection) and an optional `reason`. Coverage is incomplete: some revocations are never recorded. A revocation made by the app, or by the organization that registered the app, is recorded only in that organization, if it is recorded at all.